A city's IT manager wants Claude to read only staff calendars for a scheduling pilot. He asks the Microsoft administrator to add the calendar permissions and nothing else.

That list is two entries short for the Microsoft 365 connector for Claude Desktop in Claude for Government. The connector always requests `User.Read` and `offline_access` at sign-in, so both must be approved regardless of what is selected under **Access** on the Config page.

On the Entra app's **API permissions** page, the administrator adds these as **Microsoft Graph** **Delegated permissions**, which act on a member's behalf within what that member can already do:

- `User.Read`, found under **User**
- `offline_access`, found under **OpenId permissions**
- every permission the manager plans to select under **Access**, such as `Calendars.Read`

The administrator then selects **Grant admin consent for {your tenant name}** and confirms.